Pinned to `claude-opus-4-6` since launch, a quilting-pattern generator now needs Claude to run its rendering scripts. The maintainer fears that shell access means upgrading to a newer model first and retesting every prompt.

No upgrade is required for this. The bash tool on Claude Platform, through which Claude requests commands that the application runs in its own bash session, supports these Claude 4-generation models:

- `claude-opus-4-8`
- `claude-opus-4-7`
- `claude-opus-4-6`
- `claude-opus-4-5-20251101`
- `claude-sonnet-4-6`
- `claude-haiku-4-5-20251001`

Two of the identifiers carry a date suffix: `claude-opus-4-5-20251101` and `claude-haiku-4-5-20251001`. The pinned model, `claude-opus-4-6`, is on the list, so the maintainer keeps the model setting unchanged. She adds `{"type": "bash_20250124", "name": "bash"}` to the request's `tools` and writes the handler that runs each command and returns its output in a `tool_result` block.